# Sign-ins, launches and meetings in the compliance activity feed

The Claude Compliance API lists an organization's activities through `GET /v1/compliance/activities`. Several families of activity types follow a process from start to outcome.

Magic link sign-in has three. `magic_link_login_initiated` is recorded when a user requests the sign-in email, and the attempt is then reported as `magic_link_login_succeeded` or `magic_link_login_failed`. Integrations have a simpler pair, `integration_user_connected` and `integration_user_disconnected`.

An LTI launch is marked by `lti_launch_initiated` when it begins and `lti_launch_success` when it completes. The LTI platform integration itself appears as `lti_platform_created` and `lti_platform_updated`, which record Anthropic staff working on behalf of the organization.

The Claude Meetings assistant has the longest sequence. It is started on a member's behalf, joins the meeting as a separate participant, and writes its notes to a Claude project. Starting it produces `meeting_assistant_started`. The type `meeting_assistant_stopped` covers a stop by a member or by the service, and `meeting_assistant_access_failed` covers a refused request to start or stop it. Afterwards, `meeting_notes_distributed` is recorded both when the notes were distributed and when they could not be.

Events in between share the type `meeting_assistant_updated`: the assistant joined, did not join or left, it was asked to pause or resume, or it was told whether to treat an external guest as a colleague in the meeting. A member's own list of trusted guests is tracked separately. Adding an external guest to it produces `meeting_trusted_guest_added`, and taking one off produces `meeting_trusted_guest_removed`.